**New Linked billing app, not published yet, invoiced org. First customer tried to link and we got `access_denied`. Why?**

Your app is in testing, and that customer probably isn't on its **Test users** list. Invoiced billing, where Anthropic invoices your organization for API usage and you buy no prepaid credits, doesn't remove the testing phase. Every new Linked billing app (Claude Platform OAuth, in beta) begins there.

Until the app is live, **Who can link** reads **Test users only**. The approval page refuses anyone else, and your app receives `access_denied` if that person returns to it. The testing cap rules hold too: whoever links must set a monthly spend cap of $50 USD or less. Add the person as a test user, or publish the app. Testing uses real money.